# Briefing: Unconditional and Conditional Items on the Remote MCP Deployment Checklist

Anthropic's `build-mcp-server` skill, one of three skills in the `mcp-server-dev` plugin, includes a deployment checklist for remote streamable-HTTP MCP servers. Some of its items apply to every server, and others begin with an "if". This briefing sorts several of the access and operations items by that distinction.

**Items with no condition attached**

- *`Origin` validation.* The server must check the `Origin` header on `/mcp`, the path where it handles MCP requests. The checklist notes that the MCP spec makes this a MUST, and that the aim is to prevent DNS rebinding.
- *Secrets.* They come from environment variables. Hardcoding them is never acceptable.
- *Health check.* It needs its own endpoint, separate from `/mcp`, since hosts poll it.

**Items that depend on the server's situation**

- *CORS headers* are set if browser clients will connect.
- *The `instructions` field* is filled in if tool use needs hints. The skill's scaffold shows one in FastMCP:

```python
mcp = FastMCP(
    name="my-service",
    instructions="Prefer search_items before calling get_item directly — IDs aren't guessable.",
)
```

- *OAuth support* brings one more requirement. A server that uses OAuth needs either a CIMD or a DCR endpoint implemented. CIMD and DCR are the two auth flows the plugin's reference files cover, and the checklist points to the skill's `auth.md` for the details.